**Seeing every slide at once without overwriting earlier grids**

Choosing among a template's layouts calls for a view of all its slides, and Anthropic's `pptx` skill (anthropics/skills on GitHub) produces one as a labeled grid. There is a trap when several decks are handled in one directory: with no prefix given, the value `thumbnails` is used, so a later run replaces the grids made for an earlier deck. For that reason the skill's instruction is to supply a prefix. The tool, which accepts only `.pptx` input, is `scripts/thumbnail.py`.

```
scripts/thumbnail.py deck.pptx [prefix]
```